**Moving a workload between two clouds without losing adaptive thinking support**

Consider a service that calls Claude Opus 4.7 on one cloud and Claude Mythos 5.1 on another, relying on adaptive thinking so that each model sizes its own reasoning. Support for the feature is identical on two platforms: any model that has it through the Messages API on one also has it on the other, 17 in total across Fable, Mythos, Opus, Sonnet, and Haiku. Those platforms are Microsoft Foundry (hosted on Anthropic) and Claude Models on Google Cloud (Google managed).